**Enforcing rules for sessions routed to Bedrock or Agent Platform**

Server-managed settings don't reach a self-hosted Claude Code session whose model requests go to Bedrock or Agent Platform, since such a session doesn't fetch them. An operator of a self-hosted environment (public beta for Team and Enterprise plans) who needs rules applied to these sessions should write them into the runner image's `managed-settings.json`. With no fetch to fail, nothing triggers the startup block either, so these sessions start the same way with or without `forceRemoteSettingsRefresh`, the key that halts sessions after a failed settings fetch.